**Decision guide: tokens for everyone, or a pilot group?**

Engineering leaders adopting coding agents often face a choice between two rollouts. Boris Cherny, creator of Claude Code at Anthropic, said he hears the question all the time, and he discussed it with DoorDash co-founder and CTO Andy Fang in an Office Hours conversation.

**Option 1: a pilot.** A subset of the organization gets the tools first.

**Option 2: tokens for everyone.** All staff get a budget of model usage and room to experiment.

**Cherny's usual advice** is the second option: "give everyone tokens because you don't know who the innovation's going to come from."

**Fang's supporting observation.** Fang agreed fully. In his view, early adopters and power users of coding agents are hard to predict. Some people who are very productive in their current setup resist at first, while others whom no one would have guessed embrace the tools.

**How DoorDash set up broad access.** Fang traced the Claude Code rollout back to executive leadership support and to a partnership among IT, security and engineering. Their shared aims were to get tools to people as quickly as possible, to avoid being stringent on budgets at the start, and to optimize for exploration.

**The condition that stayed fixed.** Cherny summed up the approach as letting people explore while setting the right controls, adding that security is not negotiable. Fang agreed and said DoorDash's security team was very much in the loop, keeping its eyes on the types of tools people were getting access to.

**What came after access.** DoorDash first watched to see who adopted the tools and what those people found effective. It then highlighted successful projects and people and made those people advocates inside their own teams.